# Timeline of a vulnerability report for anthropics/anthropic-sdk-rust

The security policy of the Anthropic SDK for Rust, kept in SECURITY.md in the anthropics/anthropic-sdk-rust repository, follows coordinated disclosure. Under this approach, the reporter holds back public details for a limited period while Anthropic and the reporter work toward a fix. The stages run as follows.

**The initial report.** A reporter submits the vulnerability either through Anthropic's HackerOne submission form or by writing to security@anthropic.com. The 90-day period described below is counted from this initial report.

**Acknowledgment and planning.** In the policy Anthropic says, "We will acknowledge your report and work with you on a timeline for a fix and disclosure."

**The period without public disclosure.** Reporters are asked to refrain from disclosing the vulnerability publicly until one of two things happens: a fix has been released, or 90 days have passed from the initial report. The earlier of the two events ends the period. If a fix were released 40 days after the report, the request to wait would end then. If no fix had been released by day 90, the request would end at that point instead.

**The advisory.** Once a fix is available, Anthropic says it will publish a security advisory on GitHub.

**Credit for the reporter.** The advisory is also where recognition appears. Anthropic will acknowledge the reporter's contribution there, on the condition that the reporter gives permission.